Placeholders for non-text content come in two forms in Claude Compliance API local session transcripts (Claude Enterprise sessions that ran on users' machines). `[<block type> content not shown]`, for example `[image content not shown]`, is a `text` block that replaces an image, PDF or other binary or structured block. `[N non-text item(s) not shown]` is a single entry that replaces the non-text items inside a tool result. `truncated` is `true` in both cases: on the placeholder block in the first, on the tool result block in the second.